**Deleting a plugin or editing marketplace settings**

After a review turns up an outdated plugin in a Claude Enterprise organization, the next step might be removing it. The Compliance Access Key used for the review isn't the key for that step. The same goes for adding a plugin, updating one, adjusting its installation settings or reconfiguring a plugin marketplace. Each of these writes to the Plugins API, which is part of the Admin API, calls for an Enterprise Admin API key that carries `write:plugins`.